**`_makeAbort` in `src/client.ts`**

`_makeAbort`, in `src/client.ts` of the Anthropic SDK for TypeScript, is the model that the repository's CLAUDE.md gives for building an abort listener: a small separate function that takes only what it needs. The pattern prevents a leak. A listener on the caller's abort signal lives as long as that signal does, and so does everything its closure captures. An arrow function written inline would capture the whole enclosing scope, request body and options included, and a long-lived signal would keep all of that from being collected.